**Reading `k/N done ... ~Ns left`**

The runner in the eval scaffold for `/claude-api hillclimb` emits a progress line every 30 seconds in this form:

```
k/N done ... ~Ns left
```

The first part shows how much of the run is complete, and the last part estimates the seconds remaining. A copy is mirrored to `vN/progress.txt` in the round's directory, so the state of a background eval of a Claude-powered app can be read from disk.